# The Excel Demo: Claude and spreadsheets on the desktop

Anthropic publishes sample applications built on the Claude Agent SDK, and one of them deals with spreadsheets. The Excel Demo, kept in the `excel-demo` folder of the demos repository, is a desktop application built with Electron and powered by Claude. It showcases three kinds of AI-powered spreadsheet work: creation, analysis and manipulation.

On the creation side, a person states their requirements and Claude builds a complex spreadsheet to match. The result can contain Excel formulas and calculations, and the demo works with automatic recalculation as well. A workbook can hold several related sheets, and it can be styled with headers, colors, borders and formatting.

The second kind of work begins with a file that already exists. The Excel Demo can analyze the data in an existing spreadsheet, extract insights from it, and manipulate it. A person with a finished workbook therefore has a use for the demo, just as a person with an empty one does.

For developers, the project is a reference implementation. Reading and running it shows how to integrate the Claude Agent SDK with a desktop application, how to have Claude assist with data organization and spreadsheet design, and how to use Python scripts to generate complex spreadsheet structures.

One restriction applies to all of these uses. The Excel Demo is a demonstration intended for local development only. It should not be deployed to production, and it should not be used at scale.